**For one particular run I want my Claude Managed Agent to look at its saved notes before doing anything else. Should I edit the store's description each time?**

Leave the description alone and use `instructions` on the `memory_store` resource. That field holds guidance for a single session and is added to the `name` and `description` of the memory store (a persistent set of text files, in public beta). It accepts up to 4,096 characters. Set it in the `resources[]` entry when you create the session, as in this Python dictionary:

```python
{
    "type": "memory_store",
    "memory_store_id": store.id,
    "instructions": "Check this store before starting any task.",
}
```

Another session that attaches the same store can pass different `instructions`, or omit the optional field.